**Q: How do I see what a Claude Managed Agents session is doing as it happens?**

Open the session's event stream:

```
GET /v1/sessions/{id}/events/stream
```

It is a server-sent events (SSE) stream, and it is the primary way to receive the agent's output in real time. A session delivers its output to you as events, while you send user messages and tool results in. In the SDK, the matching call is `sessions.events.stream()`, which is preferable to hand-written HTTP.

The stream has no replay, so it won't resend what you missed while disconnected. Whenever you connect, also fetch `GET /v1/sessions/{id}/events` and dedupe the two by event ID.